**Which parts of a design does Copy Any Design by WeInc actually reproduce?**

According to WeInc's listing in the Claude marketplace, the rebuilt site keeps the "same sections, grid, spacing, type, colours, corners, shadows and phone layout" as the design you shared. That list covers how the page is arranged (sections, grid and spacing), how it is styled (type, colours, corners and shadows), and how it is laid out on a phone. Copy Any Design then fills that design with your own name and words. The starting design can come from a link to a public page, a screenshot or a mock-up.